Claude Haiku 5.5 took the place of Claude Haiku 4.5 in Claude's model selector, the menu where a user picks which Claude model to use. Anthropic announced the swap in the Claude changelog on Oct 29, 2026. Haiku 4.5 left the selector that same day, and the change applied to individual accounts on the Free, Pro, and Max plans.